The chronology tool in Litigation Legal, a Claude marketplace plugin, builds a new chronology or updates an existing one. It works from declared document sources and from uploads. According to the plugin's listing, the tool extracts dated events, de-duplicates them, and tags them by significance according to the matter theory.